**One chance per day, one inbox for the answer**

A fitness class booking service needs more throughput. Its developer intends to send a rough ask now, follow up with corrections an hour later, and copy three colleagues on the reply.

On Claude Models on Google Cloud (Anthropic managed), the route is the **Request higher limits** button, top right on the Claude Console's Rate limits page. An organization may send one request every 24 hours, so corrections belong in the form before **Send request** is clicked. **Contact email** takes a single address, and Anthropic Support replies there after its review.

Organizations with HIPAA readiness, a zero data retention (ZDR) arrangement, or customer-managed encryption keys (CMEK) turned on can't use the form. They see **Contact sales**, or an error on sending, and should reach their Anthropic account representative or sales. Any other organization may do that too.